**Q: Does Brand Voice care whether a doc actually spells out our voice versus just being written in it?**

It does, through a factor called explicitness, worth 25% in the discover-brand ranking of Tribe AI's Brand Voice plugin. Documents that explicitly define the brand voice outrank those that merely demonstrate it. Explicit brand instructions such as "Our voice is..." score 1.0. Documented tone guidelines such as "Emails should be..." score 0.7. Patterns that are implicit in templates or examples earn 0.4, and voice inferred from conversational patterns earns 0.2. A well-written template with no stated guidance therefore scores below a page that says how emails should sound.